**I've been integrating APIs for years, and I'm sure my request is correct: the `anthropic-beta: webhooks-2026-10-07` header is there and the endpoint ID is in the path. Regenerating the organization webhook signing secret on the Claude API still gives me 404. Is something gated on the account side?**

It can be. Anthropic switches on organization webhook endpoints one organization at a time. Until that has happened for yours, a call to `POST /v1/organizations/webhooks/{webhook_endpoint_id}/regenerate_signing_secret` comes back with `404` even when the beta header is present. That is the same status a missing header produces, so the two causes look alike by status code. The feature is in beta, and organizations with HIPAA readiness enabled cannot use it at all.